**Q: The default filters in the single-cell-rna-qc skill seem to let a lot of cells through. Why weren't they set tighter?**

The leniency is intentional. The scverse QC guidelines in this skill, part of Anthropic's bio-research plugin, err on the side of keeping cells for four reasons. First, stringent filtering may remove rare but viable cell types. Second, some healthy cells naturally have extreme values because of biological variation. Third, it is easier to filter more later than to recover cells that have been lost. Fourth, modern normalization methods handle moderate variation in quality, so downstream analysis is robust to it.